**Server-managed settings for Claude Code**

Server-managed settings are one of the four ways to deliver an organization's managed policy to Claude Code. An administrator delivers them in the claude.ai admin console or on a self-hosted Claude apps gateway. Claude Code fetches them at startup and polls hourly afterward. They fit when you want one place to change policy for a claude.ai organization without touching each machine.